# Configuration review: a Microsoft Foundry draft for Claude Desktop on 3P

An administrator submitted these managed settings for a single-team trial of Claude Desktop on 3P with Microsoft Foundry:

| Key | Draft value |
| - | - |
| `inferenceProvider` | `foundry` |
| `inferenceFoundryApiKey` | the resource's key |
| `inferenceCredentialHelper` | a helper executable |

The draft also scheduled a preparation visit to every laptop.

**Provider: correct.** `foundry` is the value that selects Microsoft Foundry.

**Resource name: missing.** A Foundry configuration must supply it. Add `inferenceFoundryResource`, for example `your-foundry-resource`.

**Credentials: one too many.** Exactly one credential source is allowed, and this draft has two: an API key and a credential helper, which is an executable that prints a credential to stdout at runtime. For a trial, keep the key and remove the helper.

**Laptop visits: unnecessary.** The API-key approach has no per-device preparation. Placing the key in the managed configuration as `inferenceFoundryApiKey` is the whole task.

**Suggestion: build it in the app.** The **Foundry credentials** card of the in-app configuration window ties the fields to a **Credential kind**:

* **Static API key** takes the Azure AI Foundry resource name and API key, and hides the Entra ID fields.
* **Interactive sign-in**, for in-app Entra ID sign-in, takes the resource name, the Entra ID tenant ID, the client ID and the sign-in flow, and hides the API key field. The flow is `browser`, `broker`, or empty for the default device-code flow.
* **Helper script** is the choice for a credential helper.

The Azure AI Foundry base URL is optional for both the API-key and the sign-in approach. It serves to route requests through a gateway, which this trial doesn't use, so it stays empty.